Rather than guess why the session-review page is absent from the console, Oluwaseun, who runs tenant-screening-free moving-quote agents for a removals firm, decides to read what the server printed at boot. He needs to know which phrases matter.

On a self-hosted Managed Agents server, the startup log points to why risk detection is missing:

| Startup log text | Meaning |
| --- | --- |
| `risk_detection.serve stays off` | The server is set up for several tenants, or to reject calls with no workspace |
| `the database has not applied` | The migration must run again |
| `lacks privileges` or `could not be checked` | The servers' database role needs privileges on the new tables |

These phrases don't cover every cause. Your own authorization service, a release without the feature, the `risk_detection.serve` setting, or a proxy can also keep risk detection out of the console.